**A 30-, 60-, or 90-day review of a YouTube channel**

Three time windows are available for auditing a YouTube channel with the vidIQ plugin for Claude: 30 days, 60 days, and 90 days. The channel has to be an authorized one. Performance, formats, and portfolio patterns are compared, and the result is a set of recommended actions led by evidence. No content is generated and no state is changed along the way. The component that performs this review is named `vidiq-channel-audit`.